**I've read through several plugins in the knowledge-work-plugins repo and seen tokens like `~~CRM`. The sales skills seem to skip them and just say "the CRM". Is that right?**

Yes, you read it correctly. Many plugins in Anthropic's knowledge-work-plugins repository put `~~category` placeholders in their files, where a token such as `~~CRM` or `~~email` stands for a kind of tool. The skills in the sales plugin name the category in ordinary words instead: "the CRM", "email", "the calendar", "call transcripts". The effect is the same under both conventions. A skill refers to a category, not a product, so any connector in that category works. The sales plugin's `CONNECTORS.md` still has a placeholder column that maps each category to the shared naming used across plugins.